Skills and Skill versions can be created or deleted from several places on Claude Platform: the Claude Console, a CLI sign-in, or a Developer API key. One record spans all three, on the condition that logging was already active when the change happened. Whatever occurs before an organization turns it on, or during a period when it is off, leaves no entry, and those missing entries are unrecoverable. That record is the Activity Feed of the Compliance API, which has to be set up before anyone depends on it for auditing Agent Skills.